# Five mistaken beliefs about EFS storage, corrected

Each claim below concerns customer-owned storage, the feature of Enterprise Frontier Safeguards (EFS, currently in beta) that places workspace data in a bucket in your cloud account.

**"On Claude Platform the bucket is optional."** That is only partly true. Claude Platform makes the bucket optional for Safety Cases and for Transcripts, which are readable copies of a prompt and response. For Sealed Safety Data, EFS requires it.

**"Sealed Safety Data is just a log of prompts that we can open."** It holds prompts, responses, and model reasoning, all encrypted in Anthropic's format. Owning the bucket doesn't make that data readable to your team.

**"Safety Correspondence includes the conversation."** It never carries prompts or responses. The category covers Safety Cases, which your team reviews, along with Safety Notices and your Safety Case Responses.

**"The feature is free, so the bucket costs nothing."** Anthropic's price for customer-owned storage is zero, but your cloud provider still charges for storage, reads, writes, and key operations. Any applicable network transfer is billed too.

**"We can cut off Anthropic's access at any moment with no effect on traffic."** You are able to remove the access, but there is a consequence. For Sealed Safety Data, requests in the affected workspace may be refused until you restore it. Removal also has a defined procedure, titled "Stop using your bucket", and its steps must be done in order on Amazon S3 and on Google Cloud Storage alike.